**The store-wins rule for self-hosted memory sync**

The store-wins rule settles conflicts in Claude Managed Agents (beta) when tools run in a self-hosted sandbox. A memory store is held by Anthropic, and the SDK's `EnvironmentWorker` keeps a local copy that it reconciles at intervals. A conflict means the agent modified a file that also changed remotely since the previous sync. At the following sync the worker keeps the store's version, writes it over the local file and records a warning in its log.